Claude Opus 4.5 is a deprecated model, with the deprecation announced on November 23, 2026. Its identifiers are `claude-opus-4-5-20251101` and `claude-opus-4-5`. Retirement on the Claude API is scheduled for January 22, 2027, and Anthropic recommends migrating to Claude Opus 5.5. Developers on other platforms should check which deprecation dates apply to them.